`--timeout-graceful-shutdown` is the uvicorn option to set when uvicorn hosts a Python webhook handler for self-hosted Claude Managed Agents workers (beta). On SIGTERM, uvicorn lets open requests finish and then runs the ASGI lifespan shutdown, which in FastAPI is the code after `yield` in the lifespan. The handler's shutdown routine, which cancels in-flight work tasks so they can upload changed memory files, should be awaited there. The option bounds how long uvicorn waits for open requests before reaching that hook.